**Python handler for Inference hooks: how do I get from a file request to raw bytes?**

Branch on `content.type` inside the frame's `file` object. A file frame is what your AI security server receives for an upload covered by a file check (beta, Claude Enterprise only).

```python
import base64

content = frame["file"]["content"]  # frame: parsed JSON body
if content["type"] == "base64":
    raw = base64.b64decode(content["data"])
elif content["type"] == "not_sent":
    reason = content["reason"]
```

With `base64`, `data` is the whole file as the upload route received it, in padded RFC 4648 section 4 base64. The bytes are unchecked, so parse them defensively. With `not_sent`, `reason` is `not_supported` (the route doesn't send content), `not_enabled` (your organization hasn't turned content on), or `null` if neither fits.